**Q: What tools come with the Uber plugin in the Claude marketplace? I'd like the exact names.**

The Uber plugin for Claude has two tools, and its marketplace listing names them as follows:

- `get_estimates_between_two_locations_claude`
- `publish_analytics_events`

Both identifiers are written in lowercase with underscores, and only the first one ends in `_claude`. These two tools are the full set shown for the plugin, which gets Uber price and time estimates for ride options between any two locations in the United States and hands all ride requests off to the official Uber app to be completed.